**Step 4 as written versus step 4 as run**

In Anthropic's single-agent-loop-kit repository, step 4 of the process covers turning a subagent into a tool that the main agent calls. The support-desk example's as-tool run of 2026-10-09, on `claude-opus-5`, applied step 4 to one subagent only, `diagnostics`, which reads device logs. The change is variant `v1`, commit 52251d4, on the branch `as-tool-diagnostics`. The run's plan records two places where it departed from the step.

| What step 4 says | What the run did | Reason given |
| --- | --- | --- |
| Let the main agent check the tool's conclusion against data it can read cheaply | Skipped | The router has no data tools, so the only check open to it is against the `evidence` list in the result. Handing it `lookup_error_code` would have been a second change |
| Delete the old route once the change is kept | Left in place | The person asked for it, so the branch stays exactly what was scored |

The second departure leaves live code behind. In `app/orchestrator.py` the router's enum has dropped `diagnostics`, yet `run_subagent` and the `delegate` dispatch can still reach it.

The plan also records an omission in the eval. It had identified two gaps in diagnostics coverage: a conversation in which the customer supplies the serial number on a second turn, and a serial number that does not exist. By agreement neither task was added, and both were listed as still open after the decision to keep the change.